Every regeneration of Sofia's internal reporting page looks quite different from the last, and each one keeps her waiting. She built the tool on the Claude API with a long design prompt that asks for creative fonts, palettes, animation and backgrounds all at once.

Isolated prompting suits her better. The Claude Cookbook guide "Prompting for frontend aesthetics" (October 21, 2025) uses this term for replacing its full aesthetics prompt, which covers every design area, with narrower guidance. The narrower block either targets one dimension (typography, color or motion) or locks in one theme. The guide, whose Python SDK notebook calls `claude-sonnet-5-5`, gives two benefits: faster generation times and more predictable outputs.

Sofia decides what matters most on her page, keeps her base system prompt, and appends only that block after a blank line. The guide's own examples are a typography-only prompt and a Solarpunk theme prompt.